A digital marketing analyst at a relief agency mostly cares about trends and patterns in giving. He wants to know how much of a fundraising plugin for Claude is devoted to that kind of analysis. The listing for Fundraise Up for Organizations in the Claude marketplace shows ten insights tools, all sharing the prefix `get_insights_`:

```
get_insights_agentic_giving
get_insights_breakdown
get_insights_day_time
get_insights_elements
get_insights_fundraisers
get_insights_performance
get_insights_retention
get_insights_timeseries
get_insights_url
get_insights_utm
```

These ten are the largest family among the plugin's 24 tools. The listing gives their names without individual descriptions. In its overview, Fundraise Up says the plugin lets users compare giving across periods, track retention, and see which campaigns, countries and traffic sources drive donations, which are the kinds of questions the analyst plans to ask.